**Q: When I run a flashcard drill in the law-student plugin, which cards come up first?**

The `--drill` mode of `/law-student:flashcards`, the flashcards skill in the law-student plugin of Anthropic's claude-for-legal repository, works through a fixed priority order. First come cards that are due, meaning `next_review <= today`, as long as their bucket (the card's progress stage) is not mastered. After those come new cards that you haven't attempted yet.

If nothing is due and nothing is new, the skill has Claude ask whether you want to review your mastered cards. The purpose of that review is decay prevention, and it is offered as a question, so mastered cards come up only if you say yes.